A recipe assistant asked for a long meal plan can show the first lines while Claude is still producing the rest. Readers see output in real time, so the application feels more responsive. Its code can handle the text as it comes in, refresh the interface, or run unrelated work in parallel. The Claude API feature that returns a response before the full output is finished is streaming.